A data-analytics notebook has users in the middle of long investigations on Claude Fable 5. The team plans to upgrade those sessions in place to Claude Fable 5.2, with a rollback switch in case of trouble, and asks whether the model's earlier reasoning survives each way.

Reasoning travels in `thinking` blocks, and compatibility is one-directional. Going up is safe: Claude Fable 5.2 can read blocks from Claude Fable 5, so a session that moves from `claude-fable-5` to `claude-fable-5-2` retains its prior reasoning.

Rolling back loses what the newer model thought. Claude Fable 5 is unable to read Claude Fable 5.2's blocks. Rerouting to Claude Opus 5.5 has the same effect: turns after that switch run without Claude Fable 5.2's reasoning. In both cases the API drops the unreadable blocks and the request still succeeds.